`rewindFiles()` changed its error text in version 0.3.337 of the Claude Agent SDK for TypeScript. When the call fails, the error now holds the reason alone. Earlier versions put "Failed to rewind: " in front of the reason, and that prefix was removed in this release.